Easy adoption is helped, in the view of Anthropic's customer case study, when customers can reach a model through interfaces they already know. For that reason it highlights that SQL, Python and REST API interfaces are all available for accessing Claude. The customers in question are those of Snowflake, which integrated Claude into its platform.